**Which version of the Zoom Video SDK for macOS does the Zoom plugin's versioning reference describe?**

It describes version 2.5.0. The partner-built Zoom plugin for Claude, kept in the anthropics/knowledge-work-plugins repository, includes a macOS Video SDK reference titled "macOS Versioning and Compatibility". Under its "Package evidence" heading, that reference records the SDK package as `zoom-video-sdk-macos-2.5.0.zip`. It also records the package's internal version file, which reads `v2.5.0 (75746)`. The archive name and the version file therefore agree on 2.5.0, and the version file adds the number 75746 in parentheses. Anyone comparing their own download with the plugin's notes can check both identifiers: the zip file name and the string in the version file.